**Guidelines for notifications across five channels**

Email, push, SMS, in-app and chat are the channels covered by a set of notification guidelines available to Claude through the Knock plugin, found in the plugin marketplace on claude.com. The guidance addresses how to design an effective notification system, how to write it and how to implement it. Among the plugin's seven skills, the one containing this material is knock-notification-best-practices.